Grant checks for Claude Managed Agents workload authorization grants (agent JWTs, in beta by request) come to ten, and the authorization server runs all of them before issuing an access token:

1. Issuer (`iss`)
2. Signature (`kid`, `alg`)
3. Type (`typ`)
4. Audience (`aud`)
5. Time (`nbf`, `exp`)
6. The `resource` parameter
7. `aud_tenant`, if used
8. The customer's policy for the caller
9. Scope
10. Replay (`jti`)